While logging requests for a spreadsheet cleanup agent, an engineer sees an input token count larger than any prompt the model could have read. She had been treating that number as the prompt's size and now wonders whether something is duplicated.

Her agent uses the advisor tool (beta) on the Messages API, in which an executor model consults an advisor model partway through a response. One response can therefore contain several executor iterations. Every top-level `usage` field, including `input_tokens`, `output_tokens` and `cache_read_input_tokens`, is the sum of that field across all of them.

Each executor iteration re-sends the growing conversation, so later inputs include earlier outputs, and the summed `input_tokens` exceeds the size of any single prompt. Executor iterations with 412 and 1348 input tokens, for example, produce a top-level value of 1760. She can find the individual figures in the `type: "message"` entries of `usage.iterations`.